On his first morning at a vending-machine restocking startup, a developer is told to "check the Claude dashboard" and realizes that nobody gave him a username for it. He does have AWS access, and the company uses Claude Platform on AWS.

AWS access is the way in. Claude Platform on AWS uses the standard Claude Console at `platform.claude.com`, with sign-in federated through AWS IAM:

1. Assume an IAM role that has the `aws-external-anthropic:AssumeConsole` permission.
2. Open the Claude Platform on AWS page in the AWS Console.
3. Select **Admin** or **Developer**, the two Claude Console roles, and click **Sign in**.

The AWS Console then issues a JWT and redirects the browser to `platform.claude.com`. So the thing to ask his AWS administrator for is a role that carries `AssumeConsole`.